A Bash sandboxing policy in Claude Code's own managed policy is one way to require a sandbox on an SSH host that Claude Desktop sessions connect to. Its reach is broad: it applies to every Claude Code that reads it, including Claude Code in a terminal. Settings created for it also replace the Claude Desktop policy, unless they set `parentSettingsBehavior` to `"merge"`.